The MCP tunnel proxy in a Claude Platform Docker Compose deployment (research preview) polls the file named by `tls.cert_file` and reloads it on its own. A renewed server certificate therefore takes effect without a restart. This holds for both the programmatic-access flow and the manual flow, whose proxy configs share this block:

```yaml
tls:
  cert_file: /data/tls.crt
  key_file: /data/tls.key
```